**`container` in a Claude Messages API response**

`container` is a top-level object in the example response of the Claude Messages API (`POST /v1/messages`). It has three keys: an `id` that begins with `container_`, an `expires_at` timestamp, and a `skills` array. Every entry in `skills` has `skill_id`, `type` and `version`.

```json
"container": {
  "id": "container_011CpZohnwH4vuy7gazohgSP",
  "expires_at": "2019-12-27T18:11:19.117Z",
  "skills": [
    {
      "skill_id": "pdf",
      "type": "anthropic",
      "version": "latest"
    }
  ]
}
```

The one skill listed here is `pdf`, of type `anthropic`, at version `latest`.